**GitHub Actions setup for gateways that read `x-api-key`**

Some LLM gateways, the proxies that organizations run between Claude Code and the model provider, read the credential from the `x-api-key` header. Claude Code fills that header from `ANTHROPIC_API_KEY`. In Claude Code GitHub Actions, such a gateway needs the key in that variable and the gateway address in `ANTHROPIC_BASE_URL`, both in the `env` block of the step that uses `anthropics/claude-code-action@v1`:

```yaml
steps:
  - uses: anthropics/claude-code-action@v1
    env:
      ANTHROPIC_BASE_URL: https://llm-gateway.example.com
      ANTHROPIC_API_KEY: ${{ secrets.GATEWAY_API_KEY }}
```

An `anthropic_api_key` input on the step would override the variable, so remove it.